**If I break token usage down by person, do I only get an opaque ID that I have to look up elsewhere?**

You get more than that. In the example response of the Claude API's beta Get Token Usage By Dimension endpoint (`GET /v1/organizations/analytics/usage`), the `actor` inside a row's `group` object describes a user like this:

```json
"actor": {
  "deleted": false,
  "email_address": "user@example.com",
  "name": "Jane Doe",
  "type": "user_actor",
  "user_id": "user_01WxYzAbCdEfGhJkMnPqRsTu"
}
```

The `type` is `user_actor`, `user_id` is a `user_...` ID, `name` and `email_address` identify the person, and `deleted` is a boolean. Request per-identity rows with `group_by[]=actor`. That shape is the user case; the other actor types are `api_actor`, `federated_actor` and `service_account_actor`.